# Worked Example: Reviewing Supplier Agreements with Claude for Legal Teams

Suppose an in-house lawyer has a folder of signed supplier agreements and a new draft from a counterparty. Anthropic's Claude for legal teams offering handles the two jobs with different features.

**The existing agreements.** The lawyer opens the tabular review artifact, one of Claude's ready-made, editable legal templates, and attaches the set. Claude gives each agreement its own row and places questions worth asking across the top. When an answer is flagged as risky, the lawyer follows its link to the exact passage it came from and reads the wording. If a further question arises, such as which law governs each contract, the lawyer adds a column, and that question is asked about every agreement.

**The new draft.** Claude works inside Word and Outlook, so the lawyer stays in the document. Claude reviews the counterparty's paper against the team's playbook and records its edits as tracked changes. One customer quoted by Anthropic tested this kind of markup, known as redlines, in a blind review and said its lawyers found that Claude Fable 5's redlines matched or beat its current model every time.

**Moving the agreement along.** Docusign said that, with Anthropic, it is bringing the Docusign platform directly into Claude. Its stated aim is to let legal and cross-functional stakeholders create, review and move agreements forward using natural language.

**Responsibility and data.** Throughout, Anthropic says, a lawyer stays in charge of the work and judgment. For privileged work, it states that it doesn't train on customer content by default on Team and Enterprise plans, and that retention length is set by Enterprise admins.